A quality assurance lead traces a defect to a change that an AI assistant wrote and a developer merged after a glance. Asked why, the developer shrugs: it looked right. The lead wonders whether this habit is peculiar to her team.

Anthropic's case study on cubic, a code review platform that uses Claude, described the same pattern. It named two problems. First, traditional code review processes were designed for human-written code and couldn't handle AI's rapid output. Second, and the case study called this more concerning, developers began trusting AI-generated code without proper review, assuming it was correct.

According to the case study, the very speed that made AI coding attractive was creating quality and oversight problems that existing tools couldn't address. cubic's founders, Allis Yao and Paul Sanglé-Ferrière, had noticed review failing to keep pace with generation.